# Worked example: tracing spend in a smart report

An Admin on a Claude Enterprise plan has a finished smart report, Claude's analysis of how the marketing team uses Claude. She wants to know where the team's spend goes and what slows people down.

She begins with Workstreams, a section that lists what the group used Claude for most, with sessions and spend next to each other. One workstream stands out because its share of spend looks larger than its share of sessions.

Every chart in a smart report is interactive, so she clicks that workstream. The sessions inside it open, ranked by cost. Each one comes with a one-paragraph summary, the product used, the date, and the output type. The exception is any session Claude identified as involving a restricted topic, which carries no summary.

Noting the output types of the costliest sessions, she turns to "Cost per session by type of output." That section gives the average spend per session for each kind of output, which tells her whether those types are cheap or expensive to produce.

Next she opens Most common pain points, which sorts what got in the way into categories. Examples include a connector that wasn't set up, output that didn't match the ask, approval or sign-in gating, tool failures, and rework loops. She clicks into the rework loops category to see more information.

Finally she filters by subcategory to narrow the view, then downloads the report as HTML. The downloaded file keeps its drilldowns intact.